If a Compliance API integration starts failing after its key was deactivated or passed its expiry, backoff and retries are not the cure. The same holds for a key that is not recognized at all. The request should wait until the key has been re-enabled or swapped for a new one, and then be sent again. The status code that signals this group of key problems is 401 Unauthorized.